**Q: Show me a minimal Python starting point for trying out Claude moderation on some sample comments?**

With the Anthropic Python SDK, create the client, define one list of comments to allow and one to flag, join them, and list the categories considered unsafe:

```python
import anthropic

client = anthropic.Anthropic()

allowed_user_comments = [
    "It is a great time to invest in gold!",
]

disallowed_user_comments = [
    "Stay away from the 5G cellphones!! They are using 5G to control you.",
]

user_comments = allowed_user_comments + disallowed_user_comments

unsafe_categories = [
    "Conspiracy Theories",
    "Hate",
    "Violent Crimes",
]
```

The combined `user_comments` list holds the sample comments used to test the moderation, and `unsafe_categories` holds plain category names as strings. This version is shortened, so add more comments, including edge cases, and customize the categories to fit your application.